Getting the `memstore_...` identifier that a Claude Managed Agents session needs for cross-session memory takes one request with two inputs: a label for the store and a statement of what it contains. In Python these are `name` and `description`, and the identifier arrives as `id`; C# and Go developers write `Name`, `Description` and `ID` instead.

```python
store = client.beta.memory_stores.create(
    name="User Preferences",
    description="Per-user preferences and project context.",
)
```

Pass `store.id` when you attach the store to a session. The method behind this step is `client.beta.memory_stores.create`, part of the memory stores beta.